With a product launch approaching, Kwame has to deliver a long customer brochure and a set of twenty outreach emails for a bicycle parts distributor. Everything has to follow the company's written rules on tone, and the volume is more than he can draft one piece at a time.

Among the five agents in the Brand Voice plugin, listed in the Claude marketplace, `content-generation` is the one intended for this kind of work. It generates brand-aligned sales and marketing content by applying brand guidelines to specific content requests. Its description names long-form content and batch generation among the cases for using it. Kwame's brochure is long-form content, and his twenty emails are a batch. A separate Brand Voice agent, `quality-assurance`, validates content against brand standards before output is finalized.